A town's waste department has a chat service on the Claude API with three tools, the functions Claude can ask the app to run: one finds a collection day, one books a bulky-item pickup and one reports a missed bin. The developer wrote careful definitions and takes it for granted that Claude will pick and call them properly.

That assumption needs checking. Recommended practice is to test tool interactions, which means verifying across various scenarios that Claude uses the tools correctly.

A test list for this service could include a plain question about collection day, a sofa pickup with no address given, one message that needs two tools, a recycling question that needs none, and a booking for which the pickup tool returns an error. For each case the developer records which tool Claude called and with what inputs, then compares that with the expected result.